**Skill shows "Blocked". What now?**

**Blocked** is a result of skill scanning, the security check in Claude Desktop on third-party (3P) that looks for problems such as hidden code execution, credential exposure, or data exfiltration. It means that the version you saved failed the scan, so you can't use that version. Correct the skill or plugin and upload it again. The upload starts a new scan, and if that one ends in **Pass** or **Caution**, you can use the corrected version. **Blocked** differs from **Not reviewed**, which means that the scan produced no result at all.